A stargazing guide built in Ruby needs one value from Claude's reply that doesn't appear among the documented response properties. The developer's plan is to repeat the call with raw `net/http` and parse the JSON by hand.

That detour isn't needed. Response objects in the Anthropic Ruby SDK inherit from `Anthropic::Internal::Type::BaseModel`, which gives access to all fields, unknown ones included, through `obj[:prop]` syntax. Indexing the message with a symbol reads the undocumented property:

```ruby
anthropic = Anthropic::Client.new
message = anthropic.messages.create(
  max_tokens: 1024,
  messages: [{role: "user", content: "What is a nebula?"}],
  model: :"claude-opus-5-6"
)

puts(message[:my_undocumented_property])
```

Here `:my_undocumented_property` stands in for the real field name. Pattern matching such as `obj => {prop: prop}` destructures known fields, while the bracket form is the one that reaches unknown fields as well.